A grant writer worries that if he hands off his quarterly funder summary he will lose control of the judgment that makes it good. Austin Lau of Anthropic, in his June 3, 2026 article, advises delegating to Claude Cowork the tasks whose output one already knows well. The test is whether one can tell in 15 seconds that the result is right, wrong or 70% there. Lau also separates the parts of a task. The thinking lives at the start, deciding what is wanted, and at the end, deciding whether it is right. What gets handed off is the boring middle: extracting, compiling, reconciling and reformatting. Under this approach the grant writer still defines the summary and judges the result, while Claude Cowork handles the steps in between.